**What format are the group timestamps in, and are they always present?**

*I'm parsing dates from the Claude API's List Compliance Groups response. My parser expects Unix epoch seconds and assumes that every group has both dates filled in. Safe?*

Both assumptions need to change. In a `GET /v1/compliance/groups` response, `created_at` is the group's creation timestamp and `updated_at` is its last-updated timestamp. Each one is a date-time string in RFC 3339 format, not a number:

```json
{
  "created_at": "2025-03-12T18:22:41.123456Z",
  "updated_at": "2025-03-14T09:05:17.456789Z"
}
```

Either field can also be null, so handle that case for `created_at` and `updated_at` separately before parsing. The example values carry fractional seconds with six digits, which your RFC 3339 parser should accept.